**Moving proxied Claude API code between runtimes**

A project that moves from Bun to Node.js or Deno has to rewrite its proxy setting, because the Anthropic TypeScript SDK uses a different option name on each runtime. Bun accepts the proxy's URL as a plain string under `proxy`. Node.js expects a `ProxyAgent` object under `dispatcher`, and it should come from version 7 of `undici`, since version 8's agent fails with the built-in `fetch` on Node.js 22 and 24. Deno wants the HTTP client returned by `Deno.createHttpClient` under `client`. What stays constant is the container for these keys, the object named `fetchOptions`.